A type cast gives TypeScript code access to a response property that the Anthropic TypeScript SDK doesn't declare. Cast the response object to the type you need, and the undocumented property becomes readable. Placing `// @ts-expect-error` on the response object is the alternative. Either technique works because the SDK leaves the Claude API's response alone in this respect: extra properties are not validated, and they are not stripped out.